An `AttributeError` took down a Python script that answers engineers' questions from the terminal. It happened when Claude declined a request and the script reached for a reason that wasn't there.

A declined request on the Claude API is a refusal, marked by `stop_reason` equal to `"refusal"` and explained in `stop_details`. This Python SDK pattern handles it safely:

```python
client = anthropic.Anthropic()

response = client.messages.create(
    model="claude-opus-5-6",
    max_tokens=1024,
    messages=[{"role": "user", "content": "What is a race condition?"}],
)

if response.stop_reason == "refusal":
    details = response.stop_details
    explanation = details.explanation if details else None
    print(explanation or "This request was declined.")
else:
    for block in response.content:
        if block.type == "text":
            print(block.text)
```

There are two guards. The `if details else None` expression covers a missing `stop_details`, and the `or` supplies a default message when `explanation` is null. Content is printed only in the `else` branch, so partial output from a refusal is never shown.